To check whether a risk detection flag on a Claude Managed Agents agent is backed by proof, expand the finding and look at its evidence. If an excerpt alone doesn't give enough context, open it and use **Open session** to read the session in full. The heading under which the evidence appears is **From the transcript**.